The hillclimb report for a Claude-powered app's eval can work out its metrics and performance columns from the data, and the optional `metrics` and `perf_fields` entries exist to override that inference. What cannot be omitted are the lists assigning cases to the train and test splits, `train_ids` and `test_ids`. The best round is counted from zero in `best.round`, where a value of 0 denotes the baseline run. All of these fields belong to `_state.json`.